**Q: I'm a 2L and just got off the phone with my first clinic client. Beyond who and when, what am I supposed to write in the legal-clinic plugin's contact log?**

The entry template in Anthropic's Claude for Law School Clinics plugin (`legal-clinic`) asks for four more things in the case's `log.md`. Write a summary of 2–4 sentences covering substance, plus tone where it matters. List action items both ways: what you owe the client, with a deadline, and what the client owes you, with expected timing. Add a follow-up due date if applicable. Use the notes for things like language used, family dynamics observed or client anxiety level.

```markdown
**Summary:**
[What happened, 2-4 sentences. Substance plus tone where it matters.]

**Action items:**
- [Item the student owes the client, with deadline]
- [Item the client owes the student, with expected timing]

**Follow-up due:** [date if applicable]

**Notes:**
[Anything that matters but doesn't fit above — language used, family dynamic observed, client anxiety level]
```